**Q: I'm writing my first Claude Code plugin and I'd like it to have something watching in the background without the user starting it by hand. Does the plugin system allow that?**

Claude Code 2.1.105 added background monitor support for plugins. You declare it through a manifest key named `monitors`, which goes at the top level of the plugin's manifest. Monitors declared there arm automatically, so no manual step is needed from the user. The auto-arming happens at one of two moments: at session start, or when a skill is invoked.